A museum's audio-guide team added a lookup tool to its Claude-powered Q&A feature and expects accuracy to rise by about two points. In a small trial on the unchanged app, repeated runs of the same questions already differed by five.

That small trial is the pilot run, and the amount its scores move when nothing has changed is its noise floor. Before paying for a full eval run, the developer puts the pilot's noise floor next to the size of the change the team hopes to see in the Claude app. Here a five-point floor sits beside a two-point hope, so a result could not be told apart from ordinary variation. The comparison is one of the minimum checks in the Claude API skill's pre-run eval audit, and it belongs in front of the team before anyone approves the full run.